Claude skills are instructions that tell Claude how to do a specific task, and they should never contain API keys or other credentials. When a skill needs authenticated access to a tool, it should use a connector, the component that gives Claude access to tools such as Salesforce or GitHub. Organizations rolling out Claude should include this rule in the training they give champions (the internal power users who build for their teams) and in their skill-vetting process.